When a person should no longer belong to a particular workspace in an organization, the Claude API can take them out of it with a single HTTP request. Send the `DELETE` method to `/v1/organizations/workspaces/{workspace_id}/members/{user_id}`, filling in the workspace's ID first and the user's ID second. This operation is called Delete Workspace Member, and it belongs to the Claude API's beta organization endpoints. Its response repeats the `user_id` and `workspace_id` of the membership that was deleted.